A researcher works through a very large codebase with Sonnet 5 in Claude Code on the 1M context window. After an update, he notices that his long sessions run further before the conversation gets compacted automatically, and he wonders whether he changed something by accident. He did not. Claude Code 2.1.247 changed Sonnet 5's default auto-compact window, the size that governs when automatic compaction happens, to the model's full 1M context.

As a result, Sonnet 5 sessions on the 1M window auto-compact at about 967K tokens instead of about 934K, roughly 33K tokens later than before. The change concerns the default for Sonnet 5 specifically, and the two figures apply to sessions that are on the 1M window.